Viktor's checker exits with 2 whenever it should stop a tool call, yet the calls go through on his Windows test machine. He had wrapped the program in a small script whose last line launches it, and his planned fix is to append `exit $LASTEXITCODE` to the command.

Both choices defeat a Claude Code PowerShell hook in Claude Desktop on 3P. In a `PreToolUse` hook, exit code 0 lets the tool call go on and 2 blocks it. A script whose last line runs a program ends with 0 even when that program exits with 2, so the program should start from the hook's command and not from inside a script:

```json
"shell": "powershell",
"onFailure": "block",
"command": "& \"C:\\path\\guard.exe\""
```

The command shouldn't end with `exit $LASTEXITCODE`. If the program can't start, that statement exits with 0 and the tool call goes ahead, even with `"onFailure": "block"`.